An engineer at a furniture retailer is putting together a request collection so that colleagues can inspect the service logins that Claude uses. He needs one base address and one authentication setup for the whole collection.

In the Claude Tag API (beta, limited to Claude Enterprise organizations), credentials belong to a Bundle, and every credential URL shares a prefix that contains the Bundle's ID:

```
https://api.anthropic.com/v1/organizations/claude_tag/bundles/{bundle_id}
```

He saves this as the collection's base URL, makes `{bundle_id}` a variable, and appends paths such as `/credentials` or `/credentials/{credential_id}` for each request. Every call must carry an Enterprise Admin API key together with the Claude Tag API headers, so he sets both once at the collection level. The API's beta header value is `experimental-claude-tag-2026-10-21`.